Voice dictation, part of quick entry in Claude Desktop on Mac, converts speech into text in real time, so the words appear while the person is talking. The resulting text goes to Claude as part of the message and is treated like any other text input. Quick entry is the feature for reaching Claude from any app by keyboard shortcut. Its dictation requires macOS 14 or later and the Speech recognition permission, and the voice shortcut is disabled by default because it takes over the Caps Lock key.